A signature computed from the wrong input cannot be repaired by swapping a string later. In a Claude Managed Agents (beta) sandbox, a signing client, for example one that uses AWS SigV4, reads its secret from the environment, receives a placeholder, and signs the request with that. The real secret is only inserted as the request leaves, so the signature is invalid. This limit applies to the `environment_variable` vault credential type, which suits clients that transmit the secret value verbatim.